**There seem to be two ways to get Claude on Google Cloud, and I can't tell whether picking one changes the name I use for Claude Opus 4.8.**

It doesn't. The two offerings are Claude Models on Google Cloud (Anthropic managed) and Claude Models on Google Cloud (Google managed). For the Claude 4.6 generation and later, both use the same model ID format as the Claude API:

```text
claude-{name}-{major}[-{minor}]
```

In that format Claude Opus 4.8 is `claude-opus-4-8`, with no date and no `anthropic.` prefix of the kind Amazon Bedrock uses. The choice affects IDs only for models older than the 4.6 generation, where the Google managed offering puts `@` before the snapshot date and the Anthropic managed one keeps the Claude API format.